**Q: Which env vars on my self-hosted runners would block the server-side auto mode checks?**

Two settings turn the checks off, so remove them as Claude Code auto mode's checks move to the server (update before February 16, 2027):

```
CLAUDE_CODE_AUTO_MODE_SERVER=0
CLAUDE_CODE_DISABLE_EXPERIMENTAL_BETAS=1
```

If your gateway or cloud provider needs `CLAUDE_CODE_DISABLE_EXPERIMENTAL_BETAS=1`, keep it and set `CLAUDE_CODE_AUTO_MODE_SERVER=1` in the runner's environment, or in managed settings if that's where you set the betas variable. That override doesn't work when sessions call the Anthropic API directly or through `HTTPS_PROXY`; there, remove the betas variable once any proxy accepts beta features. Claude Code self-hosted environments are in public beta on Team and Enterprise plans.